A law-school study app has Claude produce outlines of entire courses. The developer raised `maxTokens`, the cap on response length, to a large value and waits for each outline in one piece. On campus Wi-Fi, some calls end in a failure or a timeout with nothing received from Anthropic.

Streaming is what the Anthropic Java SDK documentation recommends considering for longer-running requests, and it fits this case. With streaming, the response arrives in parts instead of all at the end. A non-streaming call with a large `maxTokens` can leave the connection idle for a long stretch, and some networks drop idle connections after a certain period of time. When that happens, the request fails or times out without a response. The developer should switch the outline calls to streaming and avoid pairing a large `maxTokens` value with a non-streaming request.